A birdwatching app's developer has a scoring script, written with the OpenAI SDK, that rates how well models describe species. She wants to see how Claude does without rewriting it. The app itself is written in Swift around Apple's framework for language models.

For the script, Claude Platform offers OpenAI SDK compatibility, a layer that lets code call the Claude API with the OpenAI SDK. It is meant for testing and comparing models, which is the purpose of a scoring run.

For the app, the fit is Apple Foundation Models, a Swift package that makes Claude available as a language model in Apple's Foundation Models framework. Both are Messages API features. The compatibility layer handles the comparison, and the Swift package brings Claude into the framework the app is already built on.